Inside an Anthropic federation rule, `match` is the block that scopes access for Google Cloud workloads using Workload Identity Federation (WIF) with the Claude API. It should be locked to the narrowest scope that still fits the use case. This example is limited to one audience and one Google service account:

```json
"match": {
  "audience": "https://api.anthropic.com",
  "claims": {
    "sub": "104892101234567890123",
    "email": "inference-worker@my-project.iam.gserviceaccount.com"
  }
}
```